Artifacts are things Claude built in a chat, such as an interactive page or tool. On Claude Team and Enterprise plans they are the only content that people outside the organization can see, and only when the organization's settings allow it. Owners control two kinds of outside sharing: by email invitation and by link. The default for email invitations differs by plan: on for Team, off for Enterprise.